**When yesterday's keys don't cover today's grant**

Signature checks that worked yesterday can meet a key today that is missing from your saved set, because Anthropic rotates the keys that sign Claude Managed Agents workload authorization grants. These grants, currently in beta, are JWTs that your authorization server exchanges for access tokens. Handle rotation in two ways: refresh the key set regularly, and refresh it whenever a grant from a stored customer issuer points to a key you don't know. The header field that names the key, and so reveals the gap, is `kid`.